**Swapping in a new GitHub token from Python**

You have a new GitHub token, and a Claude Managed Agents (beta) session that is already running with a mounted repository should use it. Rotation takes two steps in the Python SDK. List the session's resources to get the repository's resource ID, here from the first item in `data`. Then pass that ID and the new token to `client.beta.sessions.resources.update`.

```python
listed = client.beta.sessions.resources.list(session.id)
repo_resource_id = listed.data[0].id
print(repo_resource_id)  # "sesrsc_01ABC..."

client.beta.sessions.resources.update(
    repo_resource_id,
    session_id=session.id,
    authorization_token="ghp_your_new_github_token",
)
```